**OpenArt: an AI video agent on the Claude Marketplace**

OpenArt is an AI video agent platform, a service in which software agents carry out the work of making video. It appears on the Claude Marketplace at claude.com, among the agents and products, where it is labeled "AI video agent" and "Powered by Claude." The listing sums up its purpose in one line: "Plan and produce ads, series and brand films, from brief to final video."

Three groups make up the platform's intended users. The first is advertising and marketing teams, the second is film and TV studios, and the third is social media creators.

By OpenArt's account, the work starts from two inputs. One is a brief, the description of what should be made. The other is whatever assets the user already has. OpenArt's agents, which are powered by Claude, turn those inputs into finished output of three kinds: video, images and audio.

Claude is one part of the arrangement, and creative models are another. The Marketplace listing says that leading creative models are available in one place. It names four kinds that users can reach from a single workspace, namely image, video, audio and 3D models, and it describes them as cutting-edge. That description is the listing's own claim about the models on offer.